Priya, who organizes volunteers for a community theater, opens an app builder and types a loose description of a shift sign-up tool. She notices that she may pick which AI does the work and wonders what happens if she has no preference.

The platform is Base44, and it was built as a multi-model platform, meaning users can choose which AI model generates their app. It also has a default. According to Anthropic's case study, the Base44 team selected Claude Sonnet as the default "creative center."

The team had three technical reasons for choosing Claude Sonnet. It could understand intent from broad prompts, such as Priya's loose description. It could generate clean code with proper structure. And it could produce polished interfaces. Priya can keep that default or select another of the models that Base44 offers.